**My cleanup job removes files right after the first API response comes back. With message threads, the server has its own copy by then, doesn't it?**

It doesn't. A message thread, the Messages API beta (header `message-threads-2026-08-12`) that stores a conversation server-side so that continue requests send only new messages, holds files by reference. The stored conversation points to each file instead of containing it.

Keep every file the conversation uses available, including files from early turns that your continue requests no longer mention. Change the cleanup job so that it runs when the conversation is finished, not after the create request returns.